**Q: Where does my `client_id` for Claude Platform OAuth come from, and what else is attached to it?**

It belongs to your OAuth app. In Claude Platform OAuth, an OAuth app is a registration in your Claude organization (your company's organization account with Anthropic), and it identifies your product to `auth.claude.com`. The registration has these parts:

- a client ID
- a name
- a logo
- a homepage
- redirect URIs

Your back end sends the client ID as `client_id` in the body of every `POST` to the pushed authorization request, token, and revocation endpoints. The parameter is required even when you also send a client assertion, the JWT that authenticates the app. The service is in beta, so endpoints and parameters can change.